An engineering manager is responsible for a large service written in Python, and his team keeps debating whether to rewrite it in another language. He would like to hear from engineers who completed a rewrite of that size with an AI model's help, on a service that carries real traffic.

Claude Resources lists an item for him called "Migrating the Messages API from Python to Rust." It concerns the service that handles every Claude Messages API request, which was moved from Python to Rust. Two of the engineers behind that migration, Arvin Aminpour and Bharat Mediratta, discuss how they directed Claude through the large-scale Rust rewrite. The example fits his question because the engineers gave the direction, Claude was the model they directed, and the service involved is the one that every Messages API request depends on.